**Somewhere to run the actions Claude asks for**

A request from Claude to click, type or take a screenshot has an effect only when code performs it. The developer therefore needs a computing environment in which each requested action can be executed programmatically. Having such an environment is a requirement for making Claude's computer use work, because Claude itself issues tool requests and does not control the computer directly.